**Q: `bedrock_entrypoint.py` in the long-horizon coding agent demo: which project modules does it pull in, and how deep does the chain go?**

In Anthropic's riv2025-long-horizon-coding-agent-demo repository, `bedrock_entrypoint.py` depends on three internal modules:

```
bedrock_entrypoint.py
  ├── src/git_manager.py (GitManager, GitHubConfig)
  ├── src/github_integration.py (GitHubIssueManager)
  └── src/cloudwatch_metrics.py (MetricsPublisher)
```

From `src/git_manager.py` it takes `GitManager` and `GitHubConfig`, from `src/github_integration.py` it takes `GitHubIssueManager`, and from `src/cloudwatch_metrics.py` it takes `MetricsPublisher`. For two of these the chain ends there. `src/git_manager.py` has no internal dependencies and uses only the Python standard library and boto3. `src/github_integration.py` has none either, relying only on PyGithub and the standard library.